Work on speeding up a Claude API application sometimes turns out to belong in a neighboring workflow. The Claude API skill allows for this with a handover, and the possible destinations are `hillclimb`, `build-eval`, `preserved-thinking-migration` and `prompt-audit`. The workflow that passes work to those four is `latency-optimize`, invoked as `/claude-api latency-optimize`, whose own goal is a shorter wait per completed task.